A car-rental company installed self-hosted Claude Managed Agents last week, and now the counter staff want to upload photos of scratched bumpers. The developer assumed that uploads came with the install. The feature for this is the Files API, which is in preview on self-hosted servers and stays off until the operator provides a file store, the place where file contents are kept. There are two kinds of store:

| Store | `backend` |
|---|---|
| Amazon S3 bucket | `s3` |
| Google Cloud Storage bucket | `gcs` |
| Azure Blob Storage | `azure` |
| Directory | `directory` |

The directory option is limited to servers that run on one host. If the company's servers are spread over several hosts, it needs a bucket; a single-machine setup can use a directory.